**Q: Once a service account is in a workspace, how do I look up that entry, change it, or take the account back out using the Anthropic Rust SDK?**

Go through the beta resource `client.beta().organization().workspaces().service_accounts()`. Its three single-account methods all target `/v1/organizations/workspaces/{workspace_id}/service_accounts/{service_account_id}`, a path that names the workspace and the service account.

Looking it up is `retrieve(ServiceAccountRetrieveParams)`, which sends `GET`. Changing it is `update(ServiceAccountUpdateParams)`, which sends `POST`. Awaiting either one returns a `BetaServiceAccountWorkspaceMember`.

Taking the account out of the workspace is `remove(ServiceAccountRemoveParams)`. It sends `DELETE` and returns a `ServiceAccountRemoveResponse`. Don't confuse this resource with the organization-level `client.beta().organization().service_accounts()`, whose `retrieve` and `update` methods return `BetaServiceAccount` and use paths with no workspace ID.